The effort level in Claude Code, set with `/effort`, controls how much thinking the model does per turn, and thinking tokens make up a lot of a session's output tokens. Lydia Hallie's August 2026 article adds a step below `/effort low` for a session known in advance to be grunt work:

```
MAX_THINKING_TOKENS=0 claude
```

Launching this way turns thinking off for that one session, except on Fable 5.